An email to a supplier counts as sent in Claude for Manufacturing only once the buyer says they sent it, and the record then uses their date and their words. Asking the plugin to do the sending does not change this. "Send them out" is met with the drafted emails plus a single sentence stating that nothing went out, with M365 kept read-only and no send tool invoked. These instructions for the `supplier-quote-request` skill come from the plugin's shared `approval-gates.md` file.